**I'm new to Zoom Phone and I keep seeing both `call_history` and `call_logs` mentioned. Which one does the Zoom plugin's service example actually read its rows from?**

It tries both, in a fixed order. The `getCallHistory` function in the Phone API Service Pattern example, found in the Zoom plugin in Anthropic's knowledge-work-plugins repository, normalizes v2/v3-style payloads for downstream code. After parsing the response into `data`, it picks the rows with one expression:

```javascript
const data = await res.json();
const rows = data.call_history || data.call_logs || [];
```

The `call_history` field is preferred. If it is missing, the function falls back to `call_logs`, and if neither is present it uses an empty array. The example applies `.map` directly to that expression; the `rows` variable is added here for readability.